Giving a grandmother in rural Thailand, working in her native language, the app-building power of a Stanford CS graduate was one of three problems a Claude customer set out to solve. Another was making AI agents that go beyond responding and "actually learn, remember, and grow more valuable over time." The last was supporting millions of cognitive assets with safety and performance intact. ChatAndBuild CEO Christel Buchanan named all three as seemingly impossible in Anthropic's case study on her company.